An Activity Feed handler, the code that processes each activity returned by the Compliance API's `GET /v1/compliance/activities`, should pass through any `type` or field value that it does not recognize. The rule covers Security posture activities. One of these has the type `org_security_control_attestation_updated` and fields such as `control`, `action` and `status`, with values like `directory_sync_enabled`, `attested` and `accepted_risk`. A handler that has no logic for such a value should still forward the activity.